Turns in a Claude Desktop Code session can begin without any typed message when a watched command produces a fresh batch of output. Third-party (3P) deployments gained this behavior on 2026-11-03 with v4.16336.0, in Code sessions that have Bash available. Administrators who don't want it can list `Monitor` in `disabledBuiltinTools`, which switches off the feature responsible, the Monitor tool.